Confirmation has to come first before anything pulled from a meeting or conversation summary is added to `TASKS.md`. Claude is told to offer the candidates, not to insert them automatically. The candidates are follow-ups that came up, action items assigned to the user, and the user's own commitments, such as saying "I'll send that over". This ask-first rule is part of the task-management skill in Anthropic's productivity plugin.